**Why the quality register is internal**

Customer names and notification deadlines are stored in each row, and for that reason the register in the claude-for-manufacturing plugin is internal. Full documents are excluded, however. No row contains the nonconformance report (NCR), the 8D, or material from a redacted customer pack; what points back to the case is an NCR reference plus a single line of summary. These limits are set by the quality register record contract in Anthropic's claude-plugins-official GitHub repository.